For a public library's catalog helper, Ingrid wants the simplest behavior: the agent looks something up, waits, then continues. Her request builder writes `null` for any option that is switched off, and creating a Claude Managed Agents session now returns a 400.

The cause is the `async_tools` field. Async tools let an agent carry on while its tool calls run, and `null` isn't an accepted way to decline them. What Ingrid wants is already the default: a session created without the field is treated as `{"type": "disabled"}`, and its agent does nothing else until its tool calls have results. She can drop the field or state the value, as in this Python SDK call:

```python
session = client.beta.sessions.create(
    agent=AGENT_ID,
    environment_id=ENVIRONMENT_ID,
    async_tools={"type": "disabled"},
)
```

Either way the choice is fixed at creation, and a session update cannot change it.